A bakery chain wants an agent to forecast flour orders from a spreadsheet export. The developer's draft TypeScript code gives the file's location as `data.csv`, the way a local script would.

In Claude Managed Agents, a file reaches a session as a resource: upload it, then list it in `resources` when calling `client.beta.sessions.create`. The entry has `type: 'file'`, a `file_id` holding the uploaded file's ID, and a `mount_path`, which must be an absolute path. The relative `data.csv` becomes `/data.csv`:

```ts
const uploaded = await client.beta.files.upload({ file })
const session = await client.beta.sessions.create({
  /* ... */
  resources: [{ type: 'file', file_id: uploaded.id, mount_path: '/data.csv' }],
})
```

One detail can surprise the developer afterwards: session creation makes a session-scoped copy, so `session.resources[0].file_id` will differ from `uploaded.id`.